Rosa maintains firmware for a greenhouse sensor, and every finished change ends the same way: check status, stage files, write a message, push, open a pull request, and later tidy up dead branches. She wants to stop leaving her train of thought to type that string of git commands.

The Commit Commands Plugin was made for this. It is a Claude Code plugin in Anthropic's `claude-plugins-official` GitHub repository, in the folder `plugins/commit-commands`. It aims to reduce context switching and manual command execution by replacing multiple git commands with a single slash command. It offers three:

- `/commit` creates a git commit with an automatically generated message.
- `/commit-push-pr` commits, pushes and creates a pull request in one step.
- `/clean_gone` cleans up local branches that have been deleted from the remote repository.

Between them, the three commands cover the chores on Rosa's list.